**The Programs page as an access indicator**

The Claude Console's **Programs** page, at platform.claude.com/settings/programs, tells a Claude Platform company whether accepting the Enterprise Frontier Safeguards (EFS) terms has given it access. The sign is **Configure**: once the page shows it, the company has access. If **Configure** doesn't appear, the cases to check are listed at the end of the Accept the terms part of the EFS setup guide. EFS is in beta.